Error handling that checks only for `sandbox_egress_restricted` is incomplete when approving a member's pending spend limit increase request through the Claude API. Every method of the API can also return the general HTTP errors, and the approval call is no exception. A client should therefore expect both the shared HTTP errors and that one specific 403 code from the beta Approve Spend Limit Increase Request endpoint.